A library catalog bot asks Claude to count overdue books across branches using a script that calls the library's database tool. The first response contains no count, and the developer suspects that the script crashed.

This is the normal pause in programmatic tool calling on the Claude API, the feature that lets Claude's code call your tools (it requires the code execution tool at `code_execution_20260120` or later). When the code calls one of your tools, execution pauses and waits for you. The response shows three signs:

- `stop_reason` is `"tool_use"`.
- A `container` ID is present.
- A `tool_use` block names the tool, and its `caller` field identifies the code execution run that made the call.

The developer's application runs the requested database lookup and returns the tool result. Execution then continues, and the script can complete and produce the overdue count.